**Applying prompting techniques to complex prompts**

Incorporating prompting techniques into complex, real world prompts is the subject of one of Anthropic's five educational courses. In the order suggested by the anthropics/courses repository on GitHub, it comes third, directly after the Prompt engineering interactive tutorial. Students looking for its Google Vertex version will find that on the `vertex` branch. The course is named Real world prompting.